**Q: I need to mass-tag a lot of contacts, and I'm nervous about setting off automations by accident. My understanding is that the ActiveCampaign plugin for Claude shows the changes first. True?**

According to the plugin's listing, yes. The component involved is data-operations, which performs bulk contact operations such as mass tagging, list migration, field cleanup and data import. The listing states that it "Always previews changes and warns about automation triggers before executing." Going by that description, a mass-tagging job in ActiveCampaign comes with a preview of the changes and a warning about automation triggers before data-operations carries it out.